A script that classifies support tickets with Claude still needs a way to receive those tickets, so a team has to decide where it sits in the overall routing architecture. Either the ticketing system notifies the code through a webhook event, or the code collects recent tickets on its own timetable. The first design is called push-based integration and the second is called pull-based integration, and these are the two ways to connect Claude ticket routing to a wider support workflow.